`user.interrupt` re-queues the work of a Claude Managed Agents session whose self-hosted worker failed a work item on a memory store mount error. The symptom that calls for it is a session that turns `idle` with the `requires_action` stop reason shortly after a worker claims the work, with no error event. Order matters: fix the worker host first, for instance by removing a leftover store directory, and then send `user.interrupt`. The next claim tries the mount again.